Devon, a platform engineer at a large retailer, wrote a nightly job that copies his company's access groups from Claude Enterprise into an internal dashboard. The company has several hundred groups, yet his first call brought back only 20, and fetching the rest took many requests.

That number is the default page size of the Claude API's List RBAC Groups endpoint, `GET /v1/organizations/rbac_groups`, a beta organization endpoint for Claude Enterprise organizations only. The optional `limit` query parameter sets how many items come back per page. Left out, it is `20`. It accepts any value from `1` up to `1000`.

Devon can ask for larger pages:

```bash
curl "https://api.anthropic.com/v1/organizations/rbac_groups?limit=1000" \
    -H 'anthropic-version: 2026-10-21' \
    -H "Authorization: Bearer $ANTHROPIC_API_KEY"
```

A value above `1000` is outside the allowed range, so any further groups have to come from later pages.